The Keenable plugin for Claude is described in its marketplace listing as keyless. In the listing's words, "Keyless: no signup or API key." A person adding this web search and page extraction plugin to Claude therefore does not, per the listing, have to register with Keenable or obtain an API key, the credential that services commonly issue to identify a caller.